**Round finished, results are in. What do I do with the forecasts the optimizer made beforehand? Archive them?**

Use them. In a Claude cost search, each proposal carries 80% intervals on score and cost for every cell (configuration), and the measured outcomes are compared with those intervals after the round. Where the results missed, shift and widen the intervals for the next round, so each round corrects the optimizer's own predictions.

One measured search shows the payoff. Both round-2 cells landed just below the optimizer's intervals. It said so and re-centered. For round 3 it registered a falsifier, a stated outcome that would mean the lever was dead, and that falsifier cleanly caught that the prompt lever produced no win.